**We got an `rvn_` object from the Safety Cases API. Is it another case to investigate?** *It doesn't look like the others.*

No, that object is a Safety Notice. In Claude Platform's Safety Cases API (beta, part of the Compliance API), a Safety Notice is a message from Anthropic. It concerns either one or more of your Safety Cases, whose IDs appear in `case_ids`, or your organization as a whole.

Read `kind.type` to learn what you have: `response_requested` asks you to respond, `warning` is a warning, and `question` is a question from Anthropic. Those three are the documented kinds, but Anthropic can add others. Give your client a default branch that accepts a kind it doesn't recognize instead of rejecting the notice.